A laundromat chain's maintenance-dispatch tool takes requests all day, and the manager asks whether the previous version can be swapped in without anyone noticing.

It can't. Redeploying an old release of self-hosted Claude Managed Agents is an outage, on Kubernetes and Docker Compose alike, and needs to be planned as one.

Wind things down in this order:

1. Stop the clients, meaning the applications that call the deployment.
2. Let running sessions finish if they can.
3. Stop any workers that you started yourself.

The platform-specific steps that replace the new release with the old one come after that. If the old release is 0.16.x or earlier, copy the files you need at this point too, because sessions can lose them when that release starts.